A technical writer is drafting a setup handout for M5Stack boards and wants readers to recognize their device among the connections that their computer lists. He needs a realistic example for every operating system.

The m5-onboard skill in the cwc-makers plugin lists the serial port names to expect. On macOS and Linux the form depends on whether the board has native USB or goes through a USB-UART bridge chip such as the CH9102.

- macOS: `/dev/cu.usbmodem1101` for native USB, or `/dev/cu.usbserial-XXXX` for a CH9102 bridge.
- Linux: `/dev/ttyACM0` for native USB, or `/dev/ttyUSB0` for a UART bridge.
- Windows: `COM3`, `COM4` and so on. Anyone unsure of the number can look in Device Manager → Ports.

His handout can add that the skill's `detect.py` script reports the port, and that the reported form is the one to pass.